Through July 30, 2028, qualifying organizations pay nothing for Anthropic's product aimed at U.S. K-12 education. That product is Claude for Teachers, which schools and districts in the United States can obtain as a free Enterprise offering. The free period carries two conditions: the organization must qualify, and the stated end date is July 30, 2028.